# Questions from hook authors about Claude Code auto mode

Auto mode is the Claude Code permission mode in which a classifier model reviews actions instead of the user. Hooks can change what that classifier reviews and what it reads.

**Can my hook bypass the classifier?**
It can. When a `PreToolUse` hook returns `"allow"`, the action can skip classifier review. An installed mod can approve an action as well. Some tool calls a mod makes, and by default some critical-path removals, also don't go to the classifier.

**Does that include messages to other agents?**
Yes. Outside Code Mode, Claude Code v2.1.222 or later has the classifier review `SendMessage` messages before delivery, including in plan mode while the classifier reviews commands. Either a hook returning `"allow"` or an allow rule matching `SendMessage` can let a message skip that review.

**Can I give the classifier information instead of bypassing it?**
Use the `classifierContext` field of a PostToolUse hook. It annotates the result of a tool call, and the classifier treats it as application-provided context. You need Claude Code v2.1.236 or later.

**What does the classifier already see?**
In Claude Code's own classifier requests, its inputs include user messages, your CLAUDE.md content, and tool calls, apart from some read-only lookups such as file reads. Incoming tool results are scanned by a separate server-side probe, which flags suspicious content before Claude reads it.

**Is each call reviewed when Code Mode is on?**
No. The code Claude writes is reviewed once before it runs, and the tool calls inside it aren't sent to the classifier. A `deny` rule can still block a call and an `ask` rule can still force a prompt, but Claude can run Bash commands in forms those rules don't match.